# Code review: the `/countdown` hook and its test (Claude Code mod)

**Change under review:** a JavaScript hook for a Claude Code mod, plus a TypeScript test that uses the `claude-code/testing` kit.

```javascript
on('command.run', { command: 'countdown' }, async ($, e) => {
  let left = Number(e.args)
  const timer = $.clock.every(1000, () => {
    left -= 1
    if (left === 0) {
      timer.cancel()
      $.ui.toast('Time is up')
    }
  })
  return {}
})
```

```typescript
const clock = mock.clock(on)
const toasts: string[] = []
on('ui.toast', ($, e) => {
  toasts.push(e.text)
  return { value: undefined }
})

await $.command.run({ command: 'countdown', args: '3' })
await clock.advance(3000)
expect(toasts).not.toEqual([])
```

**Hook: approved.** It reads the seconds from `e.args`, which carries whatever follows `/countdown`. It keeps the object that `$.clock.every` returns so that `timer.cancel()` can end the repetition at zero. Returning `{}` keeps the transcript free of output.

**Test setup: approved.** The mock clock replaces real waiting, and the `ui.toast` stub, which answers in Claude Code's place, stores `e.text` and returns `{ value: undefined }`.

**Assertion: please tighten.** The syntax is valid, since assertions follow the checked value and `.not` reverses them. However, "not empty" would also pass if the toast arrived a second early or arrived twice. Split the time into two steps:

```typescript
await clock.advance(2000)
expect(toasts).toEqual([])
await clock.advance(1000)
expect(toasts).toEqual(['Time is up'])
```

The check at two seconds rules out an early toast, and the check at three seconds confirms exactly one. `toHaveLength` could express the count too, but `toEqual` verifies the text as well.